Calls through a Claude Enterprise MCP tunnel keep failing until a replacement arrives when a tunnel check shows that your own certificate authority (CA) was revoked. The order of repair depends on whether a connect token leaked. With a leak, deploying new connect tokens comes ahead of any work on the CA. Provided that the check found no unknown certificate or token, the engineer's next move, at the Owner's request, is the procedure "If the CA was revoked."